A `null` sender on a transcript message from the Claude Enterprise Compliance API is often the expected result. Assistant messages in a remote (cloud) session never identify a sending user. User messages identify one only in sessions that an agent owns, and even there only when a sender is attributable. When those conditions are met, the user who sent the message is recorded in the message's `sent_by_user_id` field.